"Everyone says nice things in the demo, then goes back to the tool they already know." A founder of a note-taking app brings that complaint to her mentor and asks whether any company has escaped the same spot.

Gamma, an AI-powered presentation platform, did, by its co-founder's account in Anthropic's customer story. Jon Noronha said, "We were in between product-market fit," using the term for a product that meets real demand. He explained: "People liked our product, there was clearly promise, but it was missing that really strong hook that gave people a reason to abandon something they were really familiar with to use it." The change came in 2022, when the widespread availability of image generators and large language models put the team on a new path. Generative AI became the hook that Gamma had lacked.